**Timeline: two editors, one Claude Tag Bundle**

Consider a Claude Enterprise organization whose pipeline manages a Claude Tag Bundle through the beta Claude Tag API. The Bundle gives Claude GitHub access in Slack through two lists, one for write access and one for read-only access. The organization has limited manual changes and keeps the intended write access list in version control.

**09:00.** The pipeline reads the Bundle. The write access list holds `acme-labs/*` and `acme/api`.

**09:05.** A colleague opens claude.ai and adds `acme/web` to that list. Limiting manual changes doesn't stop this, because both lists stay editable by people in claude.ai.

**09:10.** The pipeline sends its stored list with the Python SDK:

```python
client = anthropic.Anthropic()

result = client.beta.organization.claude_tag.bundles.repositories.update(
    "capp_011CZkZjLP1cWxj5EtMmdgbq",
    repositories=["acme-labs/*", "acme/api"],
)
```

An update removes every repository that is missing from a list it sends, so `acme/web` is gone. The read-only list wasn't sent and is untouched.

**09:30.** The colleague adds `acme/web` again. This edit is now the later one, so it wins, and the Bundle differs from version control.

Neither the API nor claude.ai has priority in this sequence; order alone decides. The lists can't be locked, so the file in version control can never be the sole source of changes. A repository change does leave a record: the Claude Tag Activity Feed has an event for it, which is worth looking up when the lists hold something unexpected.